**Only 20 shares come back. Where are the rest?**

*A colleague shared a Plugin with lots of people, but my request to list its shares stops at 20 entries.*

List Plugin Shares in the Claude Plugins API (Claude Enterprise only) is paginated, and 20 is the default page size. Set the `limit` query parameter anywhere from `1` to `100` to change it. The response includes `next_page`, which is a string token or null. Pass a token as the `page` query parameter (maximum length 2048) to get the following page:

```bash
curl "https://api.anthropic.com/v1/organizations/plugins/$PLUGIN_ID/shares?limit=100&page=$NEXT_PAGE" \
    -H 'anthropic-version: 2026-10-21' \
    -H "Authorization: Bearer $ANTHROPIC_API_KEY"
```

Omit `page` on the first request.